**Why a directory plugin is listed but not installed**

An administrator of Claude Desktop on 3P copies a plugin into `org-plugins/`, the system-wide folder for organization plugins, and finds that users still have to install it themselves from the **Plugins** page. That is the expected result when the plugin's `.claude-plugin/plugin.json` manifest sets no other preference. Self-installation is the behavior of the default value, `"available"`, of the `installationPreference` field. Automatic installation needs a different value, `"auto_install"` or `"required"`.

```json
"installationPreference": "available"
```